**Questions and answers on the Zoom plugin's plan-zoom-product skill**

*Which plugin contains this skill?*
It belongs to the Zoom plugin, found under `partner-built/zoom-plugin` in the anthropics/knowledge-work-plugins repository on GitHub. That partner-built Claude plugin covers the planning, building and debugging of Zoom integrations. Its README says it helps with selecting the right Zoom surface, shaping implementations, debugging failures and routing to the right Zoom references, so the user does not have to read the whole doc tree first.

*How is the skill's usage written?*
The usage line is `/plan-zoom-product $ARGUMENTS`. The argument hint is "<product idea, app type, or integration goal>". The frontmatter of the same skill file sets `user-invocable: false`.

*What does Claude do once it has classified the user's problem?*
The last three steps of the workflow are these. Claude recommends the primary Zoom surface, meaning the main Zoom product or interface to build on, together with the minimum supporting pieces. It then explains why each rejected alternative is worse for the case at hand. A concrete next-step plan finishes the response.

*Which other skills does it list as related?*
There are three: `start`, `choose-zoom-approach` and `design-mcp-workflow`.

*Where does it send someone who sees a placeholder they do not recognize?*
The skill refers to `CONNECTORS.md` for unfamiliar placeholders. The same file is the place to check which tools are connected.